**Q: I posted a question in our team channel without tagging anyone. Yesterday Claude Tag jumped in on a message like that, and today it stayed silent. Is something broken?**

Most likely nothing is broken. For a top-level channel message with no @-mention, Claude Tag replies only sometimes under the default **How Claude participates** setting, the per-channel setting that controls when Claude replies. It reads the message and judges whether a reply is warranted, so two untagged messages can get different treatment.

Group DMs are similar in this respect: a top-level message in a group DM that includes Claude gets an untagged reply only sometimes. In a channel, include `@Claude` when you want a guaranteed reply, or turn unprompted replies off if you'd rather it waited to be tagged.